API version `2026-10-21` of the Claude API affects how clients transmit the API key. Claude SDK releases and `ant` CLI releases that send this version by default put the key in `Authorization: Bearer`. Microsoft Foundry clients don't do this. A proxy or gateway that reads only `X-Api-Key` misses the key from such a release, and the call fails with 401 `authentication_error`. Change the gateway so that it reads the `Authorization` header.